**How do I get Claude to turn a figure into something I can explore instead of just look at?**

Spell out the controls you want. Lesson 33 of the Claude Academy course AI Fluency for Scientists (beta) suggests this prompt, sent in the same chat where Claude built the figure:

```
Now make this figure more interactive, so that I can explore the data and not only look at it. Let me choose what is shown and what is compared, step or play through it, and click any point to see the values behind it.

Then give me one question about this data that I could only answer by playing with the figure.
```